A procurement manager sees three separate security subscriptions on the budget and asks why none of them sees a whole attack. Anthropic's July 2026 article on Outtake offers an explanation. Attackers typically move through three stages (weaponizing public data, building impersonations as lures, and exploiting internal systems), and legacy security tooling guards only one slice at a time.

The article matches each tool category to its stage. Threat intelligence tools monitor the public-data stage. Brand protection tools watch for impersonations. Endpoint tools guard the internal systems. The sequence is predictable, yet each kind of tool covers one part of it.

Outtake, an AI cybersecurity platform, takes a different approach according to the article: it unifies the full digital trust attack chain into a single defense, using fleets of AI agents that autonomously detect, investigate, and dismantle threats.